**The Sample Out-of-Memory Runbook in the Claude Managed Agents Cookbooks**

Anthropic's claude-cookbooks repository on GitHub includes tutorials for Claude Managed Agents, which is Anthropic's hosted runtime for stateful, tool-using agents. Among the example data for those tutorials is a sample runbook, a written procedure for handling one kind of incident, stored at `managed_agents/example_data/sre/runbooks/oom.md`. It is example data for site reliability engineering (SRE) work. Its title is "Runbook: OOMKilled / OutOfMemoryError", and it covers triaging and fixing out-of-memory (OOM) incidents in Kubernetes.

The runbook begins with recognition. It lists three symptoms of an out-of-memory kill: the container exits with code 137, `OOMKilled` shows up in the pod's events, and the application logs contain heap-exhausted errors.

Seeing those symptoms does not end the diagnosis. The first triage step has the responder establish where the kill came from, confirming that it was the kubelet OOM killer, identified by exit 137, and not an application-level limit. Only after that check does the procedure turn to the memory settings in the service's deployment manifest.

The runbook closes by stating how the change must be delivered. The corrected memory limit goes into a pull request (PR) opened against the infrastructure repository, and the other route is ruled out in one sentence: "Do not hot-patch the live deployment."